**Following one agreement through Anthropic's Python summarization example**

*Stage 1: a URL becomes bytes in memory.* The document is a real sublease, publicly available on sec.gov and shared with the Claude Cookbook's summarization recipe. It is stored at `capabilities/summarization/data/Sample Sublease Agreement.pdf` in the GitHub repository `anthropics/claude-cookbooks`. The example fetches it with `response = requests.get(url)` and wraps it with `BytesIO(response.content)`.

*Stage 2: text meets a list.* Once the PDF is converted to a string, `summarize_document(text, details_to_extract)` receives that string and a list of details to extract. Those two arguments are required. The other two default to `model="claude-opus-5-6"` and `max_tokens=16000`. The same function is `summarizeDocument()` in the TypeScript, Go and Java versions, `SummarizeDocument()` in C# and `$summarizeDocument()` in PHP.

*Stage 3: a prompt is assembled.* It holds the details, the instructions and the agreement. One passage covers gaps and introductions: `If any information is not explicitly stated in the document, note it as "Not specified". Do not preamble.` A lease that is silent on parking should therefore yield that fixed phrase, and the reply should begin with the summary itself.

*Stage 4: the request goes to Claude Opus 5.6.*

```python
client = anthropic.Anthropic()
response = client.messages.create(
    model=model,
    max_tokens=max_tokens,
    system="You are a legal analyst specializing in real estate law, known for highly accurate and detailed summaries of sublease agreements.",
    messages=[{"role": "user", "content": prompt}],
)
```

*Stage 5: the summary is read.* The response's `content` is a sequence of typed blocks, and the function selects the first one whose type is text:

```python
return next(block.text for block in response.content if block.type == "text")
```